# The Supplemental Anthropic Interviewer Privacy Policy: scope and key terms

Anthropic runs research studies, surveys, and interviews, and Anthropic Interviewer is one example. Anyone who takes part in this kind of research is covered by the Supplemental Anthropic Interviewer Privacy Policy.

## An addition to the main policy

The supplemental policy does not stand alone. It is meant to be read together with the Anthropic Privacy Policy, and where it addresses a matter, it applies in addition to the Privacy Policy for that matter. A capitalized term that the supplement uses without defining has the meaning that the Privacy Policy gives it.

## The term it introduces

The supplement defines "Study Participation Data" as the collective name for four kinds of information that Anthropic collects from research participants:

1. the responses the participant provides;
2. any survey or study metadata associated with them;
3. associated account data;
4. metadata about the participation itself, such as timestamps and session identifiers.

The term is therefore wider than a person's answers alone, since a session identifier or a timestamp is also Study Participation Data.

## What it leaves to the main policy

Several subjects are handled by reference. To learn what rights they have and how to exercise them, how long personal data is retained, how international data transfers are treated, or how to contact Anthropic (including its Data Protection Officer), participants turn to the corresponding parts of the Anthropic Privacy Policy. A participant who wants to exercise those rights can submit a request to Anthropic by email.